The Claude in Chrome extension can hold saved shortcuts, and Claude Desktop once had tools that let Claude list those shortcuts and start them. Claude Desktop v4.16336.0, released on 2026-11-03, removed these tools. The removal covered both abilities, listing and starting, and it appeared among the release's general changes to the app.